**Which calls need the extra header**

Forty places in a recruiting platform's back end call the Messages API. The company is about to let large employers pay for résumé screening through their own Claude organizations, and a developer has opened a ticket to change all forty call sites.

The ticket can be smaller. The company is adopting Linked billing, a beta feature of Claude Platform OAuth, whose beta header is `user-profiles-billing-2026-10-01`. Only requests that send the `billing_policy` field have to include it.

The screening calls that bill an employer send `billing_policy`, so they need the header. A call that sends the field while the platform itself pays, with `bill_to` set to `self`, needs it too, because the rule depends on the field being present. Internal calls with no `billing_policy`, such as the company's own testing, stay as they are.